A refactor, a bug fix and a test-writing pass, each running in a different repo at once: Anthropic used that picture to describe how agentic coding now works for many developers, who no longer send a single prompt and wait. In this view the person orchestrates, which means looking at results as they arrive, correcting a task that drifts and reviewing diffs before anything ships. Anthropic summed it up as "many things in flight, and you in the orchestrator seat," and gave it as the reason for redesigning the Claude Code desktop app in April 2026.